**Inventory-planner skill: dollars on every buy list**

Anthropic's inventory-planner skill, found in its small-business plugin, warns against reporting units without dollars. Its reasoning is that owners decide about cash, so a quantity alone is not a decision they can make. For a buy list, meaning the list of items recommended for purchase, the skill tells Claude to cost every line, subtotal every vendor, and state the total before asking the approval question.